Once a user has answered a deferred question in your own interface, Claude Code still needs the answer delivered. The question came from the result's `deferred_tool_use` field, and the answer travels back through the `PreToolUse` hook, which sees the identical tool call a second time and responds with `"allow"` plus an `updatedInput` containing it. The tool then runs and Claude carries on. To trigger that second pass, keep the permission host from the first run (for example a `--permission-prompt-tool` MCP tool) and resume:

```text
claude -p --resume <session-id>
```